**`Enter`, `o`, and `c` in the `/artifacts` list**

The `/artifacts` command in Claude Code lists artifacts, which are interactive pages published from a session to claude.ai. After you select one, these keys act on it:

* `Enter` depends on the artifact's state. If it's already attached to the current session, the key opens it in your browser; if it isn't, the key attaches it.
* `o` opens the artifact in your browser.
* `c` copies the artifact's link.